# How to Change the MCP Governance Working Group Charter

The charter of the Model Context Protocol (MCP) Governance Working Group (WG) is a v0.1 document. The group expects to revise it as it coalesces, including the success criteria, which are deliberately conservative. These steps take a change from idea to record.

1. **Classify the change.** A typo, a broken link or a rewording that leaves the meaning intact is an editorial fix. Anything that changes the meaning, scope or applicability of an existing rule is substantive.
2. **Land editorial fixes directly.** They may land autonomously, without the consensus and approval steps below.
3. **Reach WG consensus on any other amendment.** Inside the Governance WG, an amendment proposal needs the group's consensus before it goes further.
4. **Follow the shared amendment process.** The charter amendment process defined for all MCP groups applies here too: a Lead or a Core Maintainer makes the proposal.
5. **Obtain Core Maintainer approval.** Consensus in the WG is not sufficient, because Core Maintainers approve the amendment.
6. **Record the result.** All amendments go into the charter's Changelog, and revisions to the success criteria are tracked there as well.

A Changelog row has a date and a short description of the change. The row for 2026-12-17 reads "Matched change routes and PR access to current policy". On that date the charter's change routes and its pull request access were brought in line with current policy.

As an illustration of step 1, repairing a dead link is editorial. Raising a success threshold from 3 recorded meetings to a higher number changes the meaning, so it needs WG consensus and then Core Maintainer approval.